It is Lena's first week as an IT administrator at an architecture firm. Before writing any automation, she wants a one-off terminal command that shows which Workspaces exist in the firm's Claude organization.

A single curl request to the Claude API's List Workspaces endpoint, part of the beta organization API, does it:

```bash
curl https://api.anthropic.com/v1/organizations/workspaces \
    -H 'anthropic-version: 2026-10-21' \
    -H "Authorization: Bearer $ANTHROPIC_API_KEY"
```

The call is a `GET` to `/v1/organizations/workspaces` on `api.anthropic.com`. One header sets the API version to `2026-10-21`, and the other sends the key stored in the `ANTHROPIC_API_KEY` environment variable as a bearer token.

With no query parameters, the defaults apply: 20 items per page, no archived Workspaces and no default Workspace. Claude Platform on AWS and Google Cloud (Anthropic managed) use different hosts and credentials for the same listing.